A QA tester finds that an agent on Amazon Bedrock never uses one particular tool from a connected MCP server. Before filing a bug, he wants to see whether that single tool has its own settings and whether it is switched on.

The agent is a Managed Agents agent, so the `anthropic_beta_bedrock_agent` data source of the Anthropic Terraform provider, a public beta, can read it from its `agent_id`. The list to inspect is `tools.mcp_toolset.configs`. Each entry has three read-only attributes:

- `name` (String)
- `enabled` (Boolean)
- `permission_policy` (Attributes), the permission policy for tool execution

He looks for the entry whose `name` matches the tool, then reads `enabled` and the policy, which nests `always_allow`, `always_ask` and `auto`. The resolved defaults for all tools from that server are in `tools.mcp_toolset.default_config`.